**Q: I'm new to crypto accounting. TRES Finance mentions both reevaluations and impairments. What's the difference?**

According to the tres-cost-basis skill in the TRES Finance plugin for Claude Code, a reevaluation adjusts the fair market value (FMV) of inventory lots at a specific point in time. Inventory lots are the acquired lots of an asset that cost basis is calculated from. An impairment is a special case of reevaluation in which the FMV drops below cost. Both are created with the same `createReevaluation` mutation, and the `isImpairment` field tells them apart: `false` is a standard mark-to-market reevaluation, and `true` is an impairment write-down.